**plugin-dev use case: integrating external services**

The plugin-dev plugin's README includes an "Integrating External Services" use case for Claude Code plugins, with Asana as the example. The request "Add Asana MCP server with OAuth" goes to the mcp-integration skill, which covers SSE servers for MCP (Model Context Protocol). "Use Asana tools in my commands" is answered by that skill's tool-usage reference. For "Structure my plugin with commands and MCP", the plugin-structure skill provides patterns.